MakeBox for GoHighLevel is a plugin listed in the Claude marketplace. It connects GoHighLevel, a customer relationship management (CRM) system, to Claude. According to its listing, the plugin lets users work with contacts, conversations, SMS, appointments, pipelines and supported workflows. That work goes through MakeBox MCP, the connection that the plugin uses to reach GoHighLevel. For workflows, the listing's wording is "supported workflows".